**Briefing: the Fiscal.ai plugin for Claude**

Fiscal.ai is a plugin listed in the Claude marketplace at claude.com/marketplace/plugins/fiscal-ai. Its listing describes it in one line: "Source-linked public-company financial data and research through the production Fiscal.ai MCP." MCP stands for Model Context Protocol, and the Fiscal.ai MCP is the connection through which the plugin gets its data and research.

That description fixes three points. The subject is public companies. The material is both financial data and research, and the listing calls it source-linked. The route to that material is the production Fiscal.ai MCP.

**What is included.** Under the heading "What’s included", the listing names a component called `fiscal`. According to its description, `fiscal` uses the production Fiscal.ai MCP for source-linked public-company data and research. The areas that the description names include:

- company discovery
- filings
- financial statements
- segments and KPIs (key performance indicators)
- prices
- capitalization
- ratios

These seven areas are introduced with the word "including", and the description on the marketplace page is cut off shortly after "ratios", so they are a partial account of the component's coverage.

**Where to add it.** The marketplace page for Fiscal.ai carries an "Add to Claude" link, which opens in a new tab.